**Questions from a team lead rolling out Claude Code**

These answers follow Claude Academy's AI-native SDLC playbook.

*How should engineers begin a session?*
Plan mode is the default starting point. The engineer provides the approved `spec.md` from the Design stage, lets Claude interview them, and iterates on the plan until satisfied with it.

*How can we tell early whether planning first is working?*
Watch the two leading indicators. One is the share of changes that merge from the first implementation pass. The other is the time from plan approval to merged pull request (PR). The required data comes from PR metadata.

*What shows results later?*
The lagging indicators are rework cycles per change, also from PR metadata, and how often the merged diff still matches `plan.md`, the committed copy of the approved plan.

*Does someone have to approve every edit?*
Not in auto mode. After the engineer has iterated on and approved the plan, Claude applies each change without a per-edit prompt. The engineer's job shifts from watching edits to reviewing artifacts once longer autonomous sessions finish. With worktrees, auto mode also enables parallel work for individuals and across the team.

*When should auto mode become the default?*
It becomes the default for routine work as guardrails mature. Routine work has a tight `spec.md`, a small blast radius and existing test coverage. The guardrails are a tuned `CLAUDE.md`, skills that encode policy, hooks that block unsafe actions, and a test suite Claude can run.